**A conversation about click positions in a computer use agent**

Two engineers were reviewing an agent that controls a laptop through Claude's computer use toolset.

*Noor:* I send the raw screenshot in the `tool_result` and let the API shrink it.

*Tomas:* It won't. Computer use and browser use get no automatic resizing. A screenshot or zoom image above the model's limits comes back as a validation error, so the shrinking is your job.

*Noor:* Then Claude's click point refers to my smaller copy.

*Tomas:* Yes, and you scale it back up to the screen. Divide by the size you sent to get fractions between 0 and 1. Those fractions fit any surface you multiply them against: a screen here, or an original image or full-resolution scan in another pipeline.

*Noor:* Claude pads images. Should I subtract a margin?

*Tomas:* No. Padding goes on the bottom and right only, so the origin holds still and one linear factor per axis is enough. Clamp before scaling, though, or a point just past the edge ends up outside the target.

*Noor:* My laptop has a HiDPI display.

*Tomas:* That adds a step. When screenshot pixels differ from the screen's logical coordinates, divide by the display scale factor as well.

Noor rewrote the function in Python:

```python
def click_position(x, y, sent_w, sent_h, shot_w, shot_h, scale_factor):
    x = min(max(x, 0), sent_w)
    y = min(max(y, 0), sent_h)
    rel_x, rel_y = x / sent_w, y / sent_h
    return (rel_x * shot_w / scale_factor, rel_y * shot_h / scale_factor)
```

Here `sent_w` and `sent_h` describe the shrunken image, while `shot_w` and `shot_h` describe the full screenshot.